**How to Draft Section 7.1, Discontinuation of Study Intervention**

These steps follow `FDA-Clinical-Protocol-Template.md`, the NIH/FDA template used by the clinical-trial-protocol skill in Anthropic's `anthropics/healthcare` repository. The skill's README warns that the protocols it generates are preliminary and do not constitute FDA or IRB determination or approval.

1. **Leave the parent heading empty.** Section 7, "Study Intervention Discontinuation and Participant Discontinuation/Withdrawal," takes no text of its own. Write under its subheadings, such as 7.1 for the intervention and 7.2 for participants who leave the study.
2. **State the stopping criteria.** Describe when the intervention is discontinued (halting rules are the template's example), and include any monitoring tests and the clinical decision points tied to them.
3. **Cover temporary stops.** Give the reasons, for instance the type and quantity of adverse events, and clearly state the length of time if applicable.
4. **Specify data and resumption.** Describe what is collected at the time of discontinuation and how administration would be restarted or the participant rechallenged.
5. **Plan continued follow-up.** Describe the efforts to keep following people who stop the intervention but stay in the study. Reasonable efforts must be made to carry out protocol-specified safety follow-up procedures that capture adverse events (AE), serious adverse events (SAE) and unanticipated problems (UPs).
6. **Adapt the example text.** It begins: "Discontinuation from <study intervention> does not mean discontinuation from the study, and remaining study procedures should be completed as indicated by the study protocol." It goes on to say that when a clinically significant finding appears after enrollment, including but not limited to changes from baseline, the investigator or qualified designee determines whether participant management needs to change. Any new clinically relevant finding is reported as an AE.